Developers who build for teachers are the community for whom Anthropic publishes teaching skills as public goods. According to Anthropic, its wider work in education aims to support teachers and improve students' learning outcomes, and Claude for Teachers belongs to that work. The publishing of teaching skills takes place through the mission Anthropic calls Beneficial Deployments.